Short-form video generation and editing is handled by a product called Captions, while scaling video production is the role of Mirage Studio. Both come from one company, Mirage, and both are powered by that company's own foundation models, as its listing states. The listing appears under Creative content in "Powered by Claude", the curated directory in which Anthropic collects businesses that use Claude.